**Q: New to Claude Code at work. `/status` warns that my sandbox allow entries are ignored because of managed settings. Is something broken, and must I fix it before I continue?**

No, you are free to leave it. The warning only tells you that managed settings set `allowManagedReadPathsOnly` or `allowManagedDomainsOnly`, so the `allowRead` paths or `allowedDomains` entries in the file it names aren't applied.

If you really need those paths or domains, and the lock comes from your organization's managed settings, ask your administrator to add them there. Don't expect that alone to silence the message, though. Even after the administrator adds them, `/status` and `claude doctor` keep showing the warning until you also delete the entries from the named file.